The `availableModels` allowlist in Claude Code covers more than the main session model. It also applies to:

* Subagent and teammate models: the `model` field in subagent frontmatter, the Agent tool's `model` parameter, agent team teammate models, `CLAUDE_CODE_SUBAGENT_MODEL`, and, on v2.1.197 and earlier, the model picker in the `/agents` wizard
* The advisor model: the `advisorModel` setting and the `--advisor` flag
* The background agent model chosen in the dispatch picker